An evaluation engineer at an airline booking site compared several models with one prompt. The unfamiliar candidates scored poorly, yet a smarter one finished the hardest requests sooner. Should she trust either result?

Anthropic's commerce agents guide (September 2, 2026) says both outcomes regularly surprise teams running such a sweep. First, a prompt is tuned to a model. A smaller model usually needs instructions the current model infers on its own, and a larger one will follow to the letter instructions the smaller one was ignoring. She should give each candidate a few rounds of iteration on its failing cases before ruling it out.

Second, a more intelligent configuration sometimes wins on latency despite slower tokens, most commonly at p90 and p99, the slow end of requests. It plans tool calls better and needs fewer rounds on the most complex requests.